**Tuning a screen share for movies and animations**

When the shared screen shows moving video, such as a movie or an animation, the Zoom Video SDK for Web can optimize the share for that kind of content. An app can ask whether this optimization is supported with `stream.isSupportOptimizedForSharedVideo()` and whether it is currently on with `stream.isOptimizeForSharedVideoEnabled()`, where `stream` is the result of `client.getMediaStream()`. The call that turns it on, shown by the Zoom plugin in the anthropics/knowledge-work-plugins repository, is `enableOptimizeForSharedVideo` with the argument `true`:

```javascript
await stream.enableOptimizeForSharedVideo(true);
```